# Postmortem: a changelog agent that took two fixes to ship

**System.** A Claude Managed Agent, running in a `cloud` environment (the sandbox Anthropic provisions) with `limited` networking.

**Job.** "Update the changelog in our repo and open a PR."

## What happened

The first config had the prebuilt toolset and a `github_repository` mount with its `authorization_token`, the credential that each repo mount takes for itself. That covered editing the changelog and pushing a branch through `bash`. It did not cover the pull request, because a repo mount is filesystem-only. Opening a PR takes the GitHub MCP server and its `create_pull_request` tool.

The team added that MCP server along with its credential. Session creation then failed with a 400 naming the blocked hosts. Under `limited` networking, an agent that declares MCP servers needs either `allow_mcp_servers: true` or each server's domain in `allowed_hosts`, and the environment had neither. Setting `allow_mcp_servers: true` cleared the error.

## What would have caught it

Reading the job clause by clause against five viability conditions exposes both gaps before a run:

1. **Each action maps to an enabled tool or MCP server.** "Open a PR" had no GitHub MCP server behind it. A clause like "look it up online" would likewise need `web_search` or `web_fetch` set to `enabled: true`.
2. **Each MCP server and repo mount has its credential.** The mount's `authorization_token` was present; the MCP server needed a credential of its own.
3. **Each external host is reachable under the networking choice.** The MCP server's domain was not.
4. **Each file, repo or dataset the job mentions is mounted.** The repo was.
5. **"Done" is checkable.** An open PR containing the changelog edit qualifies.